A QA analyst tags the team's new assistant in a bug report and nothing happens, not even the placeholder that shows it has started. Her team runs the Linear × Claude Managed Agents bridge from anthropics/claude-quickstarts, a server that forwards Linear @mentions to a Claude agent.

According to the bridge's setup guide, when "Thinking…" never appears, Linear's webhook (the HTTP call that announces the mention) is not reaching the bridge. Two things need checking: the webhook URL on the Linear app, and whether the ngrok tunnel that exposes the local server is still up.

The server log may point to a different cause:

```
ignored event from org …
```

That line means either that a different Linear workspace installed the bridge first, or that the workspace sending the event is not listed in `LINEAR_ALLOWED_ORG_IDS`.